Sending a header is the whole reason that the list of a Claude Managed Agents (beta) session's files goes through the SDK's `beta` files namespace. Filtering by session with `scope_id` needs `managed-agents-2026-04-01`, which is passed as `betas: ["managed-agents-2026-04-01"]` on `client.beta.files.list`. An application that puts input files into the Files API, or pulls output files out by ID, is not tied to that namespace: both operations also work on `client.files`.